**Reference Note: Data Handling Status of Fine-Grained Tool Streaming**

Fine-grained tool streaming is the Claude Platform option, set with `eager_input_streaming` on a user-defined tool, that delivers tool input fragments as Claude writes them instead of after the server has buffered and validated each parameter value. Its data handling status has two entries and one scope.

| Item | Status |
| --- | --- |
| Zero data retention | Eligible, with restrictions applying to Covered Models |
| HIPAA | Eligible |

The two rows are worded differently. Zero data retention eligibility comes with a condition attached: restrictions apply to Covered Models. A summary that says only "eligible for zero data retention" drops that condition and is incomplete. The HIPAA entry, which refers to HIPAA readiness, reads simply Eligible.

Both entries share one applicable endpoint, `/v1/messages`. That matches how the feature is used, since fine-grained tool streaming runs through the Messages API and has the status Available there for all models.

Availability and eligibility answer separate questions. Availability says whether a request can use the feature, and the answer is yes for all models on the Messages API. Eligibility says how the feature stands with respect to zero data retention and HIPAA readiness, and that is where the Covered Models qualifier appears. An accurate one-sentence description reads: fine-grained tool streaming on `/v1/messages` is eligible for HIPAA readiness and is eligible for zero data retention, subject to the restrictions on Covered Models.